**We have several linked organizations. Do they all share one storage period for desktop transcripts?**

No. For local sessions in the Claude Enterprise Compliance API, meaning sessions run on users' machines, the storage period follows the organization that ran the session:

| Organization | Captured content is kept for |
| --- | --- |
| No finite custom period | 6 years from capture |
| Finite custom conversation retention period for chats or for all data | That period, whether longer or shorter than 6 years |
| HIPAA readiness enabled | 30 days from capture, or the custom period if shorter |

The 6-year default never applies to an organization with HIPAA readiness enabled, and a longer custom period does not extend its 30 days. One key reading several organizations can therefore see different amounts of history for each.